Three months into a company-wide AI rollout, a platform engineer at a media company is asked how much the tool is being used and whether the team can decide more finely what it connects to. The monitoring and admin controls for Claude Cowork enterprise deployments cover both requests. Usage analytics are available in two places: the admin dashboard and the Analytics API. Monitoring also includes expanded OpenTelemetry support. On the control side, there are granular connector permissions, part of the admin controls over connectors and tools. So the engineer can answer the usage question from the admin dashboard or the Analytics API, and handle the second request through connector permissions. Anthropic covers these controls in its on-demand webinar "Deploying Claude Cowork across the Enterprise — with PayPal."